An agency account manager has a client whose ads draw plenty of clicks but few purchases. The client blames the ad designer, and the manager needs to say where the trouble probably lies.

According to the `performance-report` skill in the marketing plugin of Anthropic's knowledge-work-plugins repository, each paid advertising metric speaks to a different part of the campaign. Click-through rate (CTR), clicks / impressions, reflects ad creative and targeting relevance. Conversion rate, conversions / clicks, reflects landing page and offer effectiveness. Cost per mille (CPM), the cost per 1,000 impressions, reflects awareness cost efficiency. Cost per acquisition (CPA), total spend / conversions, reflects full-funnel cost efficiency.

On that reading, a strong CTR paired with a weak conversion rate directs attention to the landing page and the offer rather than to the designer's creative.